Staff at a cybersecurity training firm generate practice exercises with a C# service that calls the Claude API. The maintainer needs a plan for refused requests, and he would like it handled on the server side instead of in the service's own client code.

Refusal fallback has a server-side form, configured with the `fallbacks` parameter. It stands beside a client-side form, which involves registering middleware and working with fallback state. Given his preference, `fallbacks` is the name to search for.

The exact way to write the parameter in C# is shown by runnable programs in the `examples/` directory of the SDK repository:

```
https://github.com/anthropics/anthropic-sdk-csharp
```

He should copy the shape from that program instead of guessing at it or converting another language's code. The Python, TypeScript, Java, Go, Ruby and PHP repositories demonstrate `fallbacks` too; only the Rust repository has no such example.